# Code review: a 30-second limit copied onto the wrong call

A developer working with the Anthropic Java SDK submitted a change with two Claude API calls. The first labels a short support ticket:

```java
import com.anthropic.core.RequestOptions;
import com.anthropic.models.messages.Message;
import com.anthropic.models.messages.MessageCreateParams;
import com.anthropic.models.messages.Model;
import java.time.Duration;

MessageCreateParams params = MessageCreateParams.builder()
    .maxTokens(1024L)
    .addUserMessage("Label this ticket: the login button does nothing.")
    .model(Model.CLAUDE_OPUS_5_6)
    .build();

Message message = client.messages().create(params,
    RequestOptions.builder().timeout(Duration.ofSeconds(30)).build());
```

The second call drafts a long user manual. It was written the same way, without streaming, with a much larger `maxTokens` value and the same 30-second timeout.

**Comment on the ticket call: approved.** `RequestOptions`, passed as the second argument to `create`, is the right tool for a timeout that belongs to one request and leaves the client's default alone.

**Comment on the manual call: switch to streaming.** A large `maxTokens` value without streaming is a combination to avoid. The connection can sit idle while the response is pending, and some networks drop idle connections after a period of time. The request can then fail or time out with no response from Anthropic. The SDK's periodic pings to the API keep the connection alive and reduce the impact of such networks, but streaming remains the recommendation for longer-running requests.

**Follow-up comment: revisit the 30 seconds too.** Moving to a stream does not escape that value. A timeout for the whole request also terminates any stream that outlasts it, so the manual would be cut off at the 30-second mark.